**Turn two works, turn three always fails**

In a houseplant-shop inventory helper, the first follow-up question succeeds and the second is rejected with a 400 every time. The code saves the ID of the opening reply and points each later request at it.

That saved value is stale. On message threads (a Claude API beta, header `message-threads-2026-08-12`), a response `id` can be continued only once, and a second try returns `thread_already_continued`. Overwrite the stored `id` after each reply, so that the next request refers to the thread's latest response:

```json
"thread": {"type": "continue", "previous_message_id": "<previous id>"}
```

One case needs a different fix. If the client never received the latest response, it has no `id` to continue from. It then replays, which means sending the whole conversation, with `system` and `tools`, in a new request with `"thread": {"type": "create"}`.